Organization review of Claude plugins applies on Team and Enterprise plans when the organization requires it. An owner, or someone with permission to review requests, checks a submitted plugin before it is published to the organization's library. The submitter's choice among Available to install, Installed by default and Required is a proposal: the reviewer sees it preselected and can change it. The reviewer also picks the audience, either everyone or specific groups.